**Would `https://svc:pass@mcp.example.com.:8443/mcp` be accepted as the `mcp_server_url` of a `wag` credential?**

That URL breaks three rules. For a workload authorization grant credential, in beta in Claude Managed Agents, `mcp_server_url` must use the default port, must have no username or password, and must have a hostname with no trailing dot. The hostname also has to be public and ASCII.

A valid form is `https://mcp.example.com/mcp`, written as the `https` URL declared on the agent. The maximum length is 2,047 characters, and the URL can't point to an MCP tunnel. The field is immutable, so a later change means replacing the credential.